**Q: Outline of an initial process letter, per the process-letter skill?**

A: The process-letter skill in Anthropic's Investment Banking plugin (anthropics/financial-services) uses six sections for an initial process letter or for indication of interest (IOI) instructions:

1. **Introduction** gives a brief overview of the opportunity and the seller's objectives.
2. **Process Overview** states the timeline, key dates and expected number of rounds.
3. **IOI Requirements** lists what the buyer should include in its initial indication.
4. **Submission Details** says where to send it, the deadline (date and time) and the format.
5. **Confidentiality Reminder** refers to the NDA (non-disclosure agreement) and data room access.
6. **Contact Information** provides banker contacts for questions.